Two days is the typical window within which a recording is deleted after a voice conversation with Claude on Apple Watch, in the case where the watch never asks about sharing and therefore shares nothing with Anthropic. That case arises when the iPhone's voice recording sharing choice is set to "Ask each time." Whatever sharing choice was made on the iPhone is the one that applies to conversations held on the watch.